**Q: My client already talks to the Docker version of the Agent SDK hosting cookbook's agent. I believe the request path and body stay the same on Kubernetes. True?**

True. The Kubernetes gateway in the Claude Agent SDK hosting cookbook (anthropics/claude-cookbooks) uses the same path and shape as Tiers 1 and 2: `POST /sessions/{session_id}/messages` with a JSON `prompt`. The base URL changes, and a bearer token identifying the calling tenant is required:

```bash
curl -N -X POST http://localhost:8080/sessions/demo/messages \
  -H "Authorization: Bearer $ALICE_TOKEN" \
  -H 'Content-Type: application/json' \
  -d '{"prompt": "What tools do you have?"}'
```

Here `$ALICE_TOKEN` is a demo tenant token printed by `kind-quickstart.sh`. The first request on a new `session_id` claims a pre-warmed standby pod, or spawns a pod if the pool is empty. Later requests with that ID go to the same pod, so the agent sees a continuous conversation.